**Does NumbersGame MCP have tools for bank transactions or bulk operations? Names, please.**

It has both. NumbersGame MCP, the Claude marketplace listing that connects QuickBooks Online and Xero to Claude, lists three tools for bank transactions: `approve_bank_transactions`, `book_bank_transaction` and `bulk_book_bank_transactions`. The last of those is also a bulk tool, and two more carry the same prefix: `bulk_assign_classification` and `bulk_create_transactions`. The tool list also includes `complete_report_run`. Note the spelling when you refer to them: `book_bank_transaction` is singular, while `approve_bank_transactions` and `bulk_book_bank_transactions` are plural.